**Q: One issuer per team?**

*I'm onboarding a second team with the Anthropic Terraform provider. The first team already federates from GitHub Actions. Do I add a fresh `anthropic_federation_issuer` for the new folks?*

No. When your Anthropic organization already has a federation issuer for GitHub Actions, don't create another. Import the existing issuer into Terraform and set the resource's `name` to the name the issuer already has. The new team's `anthropic_federation_rule` can then reference it through `issuer_id`. One restriction applies after the import: if that issuer backs a rule with the `org:admin` scope, make any later change to the issuer in the Claude Console instead of through Terraform.